**Why older Claude Code versions dumped minified code in a deleted directory**

Starting `claude` inside a directory that no longer exists gives different output depending on the version. On v2.1.239 and later, Claude Code explains the problem with a message such as `The current directory no longer exists (it was deleted or moved). Start Claude Code from an existing directory.` Earlier releases crashed instead: stderr filled with minified bundle source and an unformatted stack trace identified by `ENOENT ... uv_cwd`.